**Q: Isn't Crunched basically a generator for standard DCF templates?**

No, and its co-founder argues that templates aren't what professionals are missing. Crunched, an AI Excel analyst built on Claude, uses a forward-deployed model, meaning that it tailors the product to each firm's specific modeling and data integration needs. In Anthropic's case study on the company, co-founder Michael Sakowski explained: "Professionals aren't asking AI to create another DCF template—they already have those. They need help solving firm-specific pain points one at a time to drive productivity." DCF stands for discounted cash flow. Sakowski also said that driving Excel productivity is not only about building models from scratch.